**A complete federation rule for one AWS IAM role**

*Could someone show me a full example rule that lets an IAM role reach the Claude API? I learn faster from real JSON.*

This Workload Identity Federation (WIF) rule, named `prod-inference`, matches AWS STS tokens on the ARN of the `inference-worker` role and the audience `https://api.anthropic.com`:

```json
{
  "name": "prod-inference",
  "issuer_id": "fdis_...",
  "match": {
    "subject_prefix": "arn:aws:iam::123456789012:role/inference-worker",
    "audience": "https://api.anthropic.com"
  },
  "target": { "type": "service_account", "service_account_id": "svac_..." },
  "workspace_id": "wrkspc_...",
  "oauth_scope": "workspace:developer",
  "token_lifetime_seconds": 600
}
```

`issuer_id` points to your registered federation issuer, and `target` names the Anthropic service account that the role maps to. The example also names a workspace, sets the OAuth scope to `workspace:developer`, and sets the token lifetime to 600 seconds. Substitute your own IDs and role ARN, in the Claude Console wizard or the Admin API.